# The `model` object in Claude Managed Agents

In Claude Managed Agents (beta, header `managed-agents-2026-04-01`), an agent is a reusable, versioned configuration of model, system prompt, tools, MCP servers and skills. Its `model` field can be a plain ID string such as `"claude-opus-5-6"`. Three settings, however, are reached through the object form of `model`, where they sit next to `id`.

**Effort.** An effort level is chosen by writing, for instance, `{"id": "claude-opus-5-6", "effort": "high"}`. Five level strings exist: `low`, `medium`, `high`, `xhigh` and `max`. The same field also takes an object, so `"effort": {"type": "high"}` is another way to ask for the high level.

**Speed.** Fast mode is turned on with `speed`, as in `{"id": "claude-opus-5-5", "speed": "fast"}`. The chosen model has to be one that supports fast mode on Claude Managed Agents, and fast mode is billed at premium pricing.

**Inference geo.** The `inference_geo` field pins the geography used for the agent's model requests. Its two accepted values are `"us"` and `"global"`. An agent with no pin does not lock in a value when it is created. Each of its model requests follows whatever default inference geo the workspace has at the moment that request is served. Not every model supports the field, and setting it on a model that lacks support produces a 400 error.

| Setting | Field | Example value |
| --- | --- | --- |
| Effort level | `effort` | `"high"` or `{"type": "high"}` |
| Fast mode | `speed` | `"fast"` |
| Inference geo | `inference_geo` | `"us"` or `"global"` |

Some agent configuration behavior works differently on Amazon Bedrock.